**Anthropic apps - Claude Code and computer use (course module)**

"Anthropic apps - Claude Code and computer use" is a module in the Claude Academy course "Building with the Claude API". It starts with a lesson named Anthropic apps, followed by Claude Code setup, Claude Code in action, and Enhancements with MCP servers. MCP stands for Model Context Protocol, which is the subject of the module just before this one.